On weekends, Kofi builds small projects for his cycling club. His next one needs something that answers web requests, a job that runs on a schedule, and a small database for ride sign-ups, and he wants to put it all on the platform where his other projects live.

That platform is Val Town, and the Claude marketplace has a plugin whose listing begins "Build and deploy on Val Town." The plugin bundles two things: the Val Town MCP server and a set of platform skills. The areas those skills cover include HTTP vals, cron/intervals and SQLite, which correspond to Kofi's web requests, scheduled job and database. Because the server and the skills are bundled, he has one listing to look up. It is on the Plugins page at claude.com/marketplace/plugins, among 2453 plugins.